The Anthropic SDK alone is not enough for wrapping a Model Context Protocol (MCP) server as Claude Managed Agents (beta) custom tools; its client-side MCP helpers, which make server tools runnable by a worker, need an MCP SDK too. TypeScript projects add `@modelcontextprotocol/sdk` from npm, and Go projects add `github.com/modelcontextprotocol/go-sdk`. Ruby takes three gems: `mcp`, `faraday` and `event_stream_parser`. C# uses `ModelContextProtocol`, Java `com.anthropic:anthropic-java-mcp`, and PHP `mcp/sdk` through Composer. Rust uses `rmcp` with the features `client,transport-streamable-http-client-reqwest`.